**How to upgrade a Claude Opus or Claude Sonnet model without resizing prompts (Python SDK)**

These steps cover token limits only: the context window (how much input fits) and the max output (the longest response). They say nothing about other differences between versions.

1. **Identify the starting model.** Claude Opus 4.6 (`claude-opus-4-6`) and Claude Sonnet 4.6 (`claude-sonnet-4-6`) are both current and Active, with 1M context and 128K max output.

2. **Pick a target that exists.** The two families do not step through the same numbers. Versions 4.7 and 4.8 are current only for Opus, as `claude-opus-4-7` and `claude-opus-4-8`, both Active with those same limits. From Claude Sonnet 4.6, the lowest-numbered current Sonnet, the other current choices are `claude-sonnet-5`, `claude-sonnet-5-5` and `claude-sonnet-5-6`.

3. **Leave the size settings alone.** All four current Sonnet models have 1M context and 128K output. On the Opus side, the path from `claude-opus-4-6` through `claude-opus-4-7`, `claude-opus-4-8`, `claude-opus-5` and `claude-opus-5-5` to `claude-opus-5-6` changes neither figure.

4. **Store the alias.** Claude Opus 5.6 (`claude-opus-5-6`) and Claude Sonnet 5.6 (`claude-sonnet-5-6`) are Active and have no separate full ID. Their limits also match each other, at 1M tokens of context and 128K of output.

5. **Compare live values.** With `client` as a Python SDK client, the Models API returns both limits as typed attributes:

```python
upgrades = [
    ("claude-opus-4-6", "claude-opus-5-6"),
    ("claude-sonnet-4-6", "claude-sonnet-5-6"),
]

for old_id, new_id in upgrades:
    old = client.models.retrieve(old_id)
    new = client.models.retrieve(new_id)
    same = (old.max_input_tokens == new.max_input_tokens
            and old.max_tokens == new.max_tokens)
    print(old.display_name, "->", new.display_name, same)
```

Here `max_input_tokens` is the context window and `max_tokens` is the max output.